Viktor builds market-monitoring agents that search the web turn after turn. His longest runs die before finishing because the conversation fills up, and the runs that survive consume a great many tokens. He is looking for evidence that clearing old results helps with either problem.

Anthropic reported a relevant test on September 29, 2025, for context editing, the Claude Developer Platform feature that automatically clears stale tool calls and results when a conversation approaches token limits. The test was a 100-turn web search evaluation.

In that evaluation, context editing enabled agents to complete workflows that would otherwise fail due to context exhaustion, meaning the context window runs out of space. It also reduced token consumption by 84%. The result touches both of Viktor's concerns, completion and token use, and the 84% figure belongs to that 100-turn evaluation.